# Code Review: A Scripted Claude Code Call Without `--bare`

**Submitted change.** A nightly job summarizes the repository with Claude Code's non-interactive mode, `claude -p`:

```
claude -p "summarize this codebase" \
    --output-format=stream-json \
    --verbose
```

**Comment 1: startup cost.** As written, this command takes the default path. Unless told otherwise, `claude -p` looks for local `CLAUDE.md` files, settings and MCPs (Model Context Protocol servers that connect Claude to outside tools) as it starts. The Claude Code SDKs for TypeScript and Python share that default. Adding `--bare` makes startup roughly 10× faster:

```
claude -p "summarize this codebase" \
    --output-format=stream-json \
    --verbose \
    --bare
```

**Comment 2: name the inputs.** Nobody is at the keyboard during this job, and for non-interactive runs it is usually better to state the configuration than to depend on whatever the search finds. If the job needs instructions, tool servers or settings, pass them with flags such as `--system-prompt`, `--mcp-config` and `--settings`.

**Author's reply.** "If it is that much faster, why isn't it already the default?"

**Comment 3: it is opt-in for now.** The Claude Code team describes the present default as a design oversight dating from when the SDK was first built, and says a future version will flip the default to `--bare`. Until that happens, the faster behavior comes only when the flag is on the command line, so please add it here.

**Outcome.** Approved once `--bare` is added and any configuration the job depends on is passed through explicit flags.